After a legal hold goes out, its scope can change, custodians can leave, and eventually it may be lifted. The Litigation Counsel plugin (`litigation-legal`) in anthropics/claude-for-legal handles renewal by recording scope and custodian changes, drafting a new notice version, flagging departed custodians, and updating `last_refresh` and `next_refresh`. It handles lifting by recording the release date and retention instruction, drafting a release notice, and setting `released:`. Claude is to show the draft notice and the log diff and get confirmation before writing. These are the `--refresh` and `--release` flags of `/legal-hold`.